# Handoff letter: the report uploader

Hi Tomasz,

You're taking over the small Rust program that sends our weekly report to the Claude API. It uses the Anthropic Rust SDK, which is in beta, so minor releases before 1.0 can break things.

The client is set up once. The SDK's default timeout is 10 minutes per request, and I wanted a failure sooner, so `timeout()` on the builder sets one minute for all requests. I also attached middleware, meaning code that the SDK runs around each request. Ours prints the status:

```rust
let log = middleware::from_fn(async |request, next| {
    let response = next.run(request).await?;
    println!("{}", response.status());
    Ok(response)
});
let client = ClientBuilder::from_env()
    .timeout(Duration::from_mins(1))
    .middleware(log)
    .build()?;
```

Inside the closure, `next.run(request)` produces the response, and the closure returns it as `Ok(response)`. If one message call needs its own limit, chain something like `.timeout(Duration::from_secs(20))` after `create(params)` and before `.await`. Other calls keep the client's value.

The upload has three stages: build an `Upload`, send it, then point to the file by its ID.

```rust
let upload = Upload::from_path("report.pdf")
    .await?
    .content_type("application/pdf");
let file = client.files().upload(upload).await?;
let document = DocumentBlockParam::from_file_id(&file.id);
```

`document` is what goes into a message. It is made from the file's ID, which the upload call returns.

Next month you'll be generating text notes in memory. Swap the first statement for `Upload::from_bytes("Crabs walk sideways.", "notes.txt").content_type("text/plain")` with your own content and name. Remove that `.await?`, since only `from_path()` is awaited. The other two lines stay unchanged.

Good luck,
Ilse